A Claude API beta header serves early access. Sending one lets a developer use experimental features and new model capabilities at a stage when the standard API does not yet include them. Claude Managed Agents gives a concrete case: its prebuilt self-hosted workers, in beta on the Claude API and Claude Platform on AWS, require the header `managed-agents-2026-04-01`.